**Q: I see `resource_arn` on the Bedrock agent data source in the Anthropic Terraform provider. Is that the ARN of the IAM role the agent uses?**

No. On `anthropic_beta_bedrock_agent`, `resource_arn` is the ARN of the Managed Agents agent itself and does not refer to an IAM role. The value never changes, and it is null for an agent that was created without one. If you are looking for a role, check `execution_identity.aws_role.role_arn` instead: that is the IAM role a session can take when its create-session request names no role.